**Why does Claude Code ignore my "keep the code clean" instruction in CLAUDE.md?**

CLAUDE.md, the markdown file of persistent instructions that Claude Code reads each session, is context for Claude and isn't enforced configuration. The wording you choose therefore affects how reliably Claude follows it. A useful test is whether someone could check the result and tell that the rule was obeyed, and "keep the code clean" fails that test. Rewrite vague rules as concrete, verifiable ones:

- Replace "Format code properly" with "Use 2-space indentation".
- Replace "Test your changes" with "Run `npm test` before committing".
- Replace "Keep files organized" with "API handlers live in `src/api/handlers/`".

Each rewritten version names an exact value, command, or directory.